**Our typical agent run costs around five dollars. What do I put in so a runaway one can't drain the account?**

Use the `budget` setting, and size it to what you expect a run to cost. In Claude Managed Agents (beta), a budget is a spending cap, and it belongs on each session and on each deployment.

Watch the unit: the amount is given in cents. For your five-dollar runs, a $5 cap is written "500". Entering "5" would cap the run at five cents.

C# and Go spell the field `Budget`. It's also worth adding a webhook alert that fires when a session reaches its budget, which is one of the recommended alerts alongside a session going idle or terminating.